**The Workflow tool call in `claude -p` and the Agent SDK**

The Workflow tool call is how a dynamic workflow, a script that orchestrates many subagents, gets started in Claude Code. In `claude -p` runs and in the Agent SDK, Claude Code doesn't display the approval prompt that the interactive CLI uses. The call instead goes through the same permission evaluation as everything else in the session. That means deny rules, ask rules, and `dontAsk` mode all apply to it, so the missing prompt is not an automatic approval.